A volunteer who organizes book club calls is tired of ticking the same boxes for every Zoom session. He wants a helper that needs only a title and a time.

In the `MeetingManager` example class of the partner-built Zoom plugin (anthropics/knowledge-work-plugins), the method `createScheduledMeeting(topic, startTime, duration = 60)` does this. It builds the following request data:

```javascript
const meetingData = {
  topic,
  type: 2,
  start_time: startTime,
  duration,
  settings: {
    join_before_host: false,
    waiting_room: true,
    auto_recording: 'cloud'
  }
};
```

The value `type: 2` makes it a scheduled meeting with a fixed date and time. The three settings are the same on every call: joining before the host is off, the waiting room is on, and automatic recording is set to `'cloud'`. The duration defaults to 60 unless he passes a third argument. The method logs the new meeting's `id` and returns the meeting.